Inside an `agent_toolset_20260401` entry, `default_config` supplies the baseline settings for the tools of the Claude Managed Agents built-in toolset (beta header `managed-agents-2026-04-01`). The value below enables the tools by default and sets the `auto` permission policy, under which a tool call can pause for approval. A tool named in the neighboring `configs` array can override the default.

```json
"default_config": { "enabled": true, "permission_policy": { "type": "auto" } }
```